To control which endpoints Claude Code HTTP hooks may call, define a list of permitted URLs; a handler whose URL doesn't match the merged list won't run. That list is `allowedHttpHookUrls`. To control which environment variables get substituted into an HTTP hook's headers, define `httpHookAllowedEnvVars`, and Claude Code interpolates nothing outside it. Placement depends on whose hooks you want covered: organization-deployed hooks need the allowlists in managed settings, while other hooks can be covered from any settings file.